A time figure with no declared unit is set aside for that operation until the plant confirms whether it means minutes or hours. Declared units convert exactly, and the conversion appears a single time, for instance 7.00 min/pc = 0.117 h/pc. On the internal sheet, setup is expressed in hours, run is expressed as minutes per piece, and the `time_unit_flag` from the dataset travels along. These unit rules are part of the hours ladder used by `quote-build` in Anthropic's Claude for Manufacturing plugin.